**The tool I use for prospecting isn't among outreach-composer's connectors. I assume that means I'm stuck?**

That assumption is mistaken. The outreach-composer skill in Anthropic's small-business plugin describes its named connectors as "the tested paths, not a wall." If you want the flow to use a tool that isn't connected or listed, Claude is told to offer `build-connector`. That skill checks the connector directory first and otherwise connects through Zapier. It never hand-builds against a raw API. Once the connection exists, the tool joins outreach-composer like any other optional connector, and the same approval gates apply to it, so nothing is sent without your explicit yes for that batch.